An incident-response agent on Claude Opus 4.5 pulls logs, checks metrics, and queries deploy history in one long turn, reasoning after each lookup. Its developer, Priya, wants a large reasoning allowance for the whole investigation, and she assumes that she has to raise the response limit above it.

With interleaving she doesn't. Her agent uses extended thinking (thinking type `"enabled"` with `budget_tokens`) and the `interleaved-thinking-2025-05-14` beta, which lets Claude Opus 4.5 think between tool calls. In that mode `budget_tokens` covers all the thinking blocks of one assistant turn, so it can be larger than `max_tokens`. The usual rule that the budget stays below `max_tokens` applies only without interleaving.

A ceiling still exists. With interleaving, the maximum budget is the model's context window, and the Claude API returns a 400 error for a larger value.